**Checking an EFS S3 setup before relying on it**

*Our cloud team says the bucket, key and roles are done. I'm nervous about taking that on faith. Is there something on Anthropic's side that verifies the configuration?*

Yes: the **Connect storage** dialog in the Claude Console. For customer-owned storage on Amazon S3, the Enterprise Frontier Safeguards (EFS, beta) feature that keeps a workspace's Sealed Safety Data in your own cloud account, this dialog does two jobs. It hands out the setup file, and it tests your setup.

An Organization Admin is the person who gets that file and connects the bucket, so ask one to open the dialog if you don't hold the role. After the test passes, the bucket can be used in a workspace.